**Q: Our backend is Go and a partner team writes PHP. How does each Claude SDK spell the two storage fields for attaching an EFS bucket?**

The fields are `safeguards_storage` and `transcripts_storage`, set on the Admin API request that attaches a customer-held bucket to a linked workspace for Enterprise Frontier Safeguards (EFS). Your two teams will see different capitalization:

| Field | Java, PHP | C#, Go |
|---|---|---|
| `safeguards_storage` | `safeguardsStorage` | `SafeguardsStorage` |
| `transcripts_storage` | `transcriptsStorage` | `TranscriptsStorage` |

So your Go code uses `SafeguardsStorage` and `TranscriptsStorage`, while the PHP team uses `safeguardsStorage` and `transcriptsStorage`. In either language, when attaching a bucket to a workspace already linked to a customer, point both fields at the same bucket and turn off Anthropic Human Review in that request.